Two bug reports landed on the same day for a beekeeping advice app. On the mobile backend, hive-diagnosis calls to Claude came back with a 400 error. On the web backend, answers arrived normally, but the line meant to describe Claude's current step stayed empty.

Both backends set `thinking.display` to `"titles"` to request thinking titles, the beta Messages API feature that streams short status lines while Claude thinks. That setting goes wrong in two ways:

- **A 400 error.** The mobile code had left out the beta header. Without `thinking-display-titles-2026-12-01`, the value `"titles"` returns a 400.
- **A silent fallback.** The web code sent the header but did not stream. When a request can't get titles, as with a non-streaming call, the API treats `"titles"` as `"omitted"`.

The mobile fix is to add the header to each request. The web fix is to stream the request.